**From intestinal epithelium to liver**

Genetic manipulation is difficult in intestinal epithelium, while liver offers easier options for it. A researcher facing that technical obstacle can consider moving the project to liver, provided the new setting has similar scientific value. Swapping one biological system for another to reduce technical risk is a mitigation strategy in the risk assessment skill of Anthropic's Bio-Research plugin, where this example appears under the heading "Change the System".